**We manage two Claude organizations. Can I build the model-to-rate-limit-group table once and ship it to both?**

Build it per organization. In Claude Platform's Rate Limits API, the `models` list of a `model_group` entry covers only the models that your organization has access to, so two organizations can see different lists.

Within one organization the mapping is unambiguous. `models` holds every model ID and alias that counts against the group, both dated IDs such as `claude-sonnet-4-5-20250929` and undated aliases such as `claude-sonnet-4-5`, and any model string you pass to the Messages API appears in exactly one `model_group` entry. In Python, with that organization's Admin API key:

```python
client = anthropic.Anthropic()

group_of = {}
for entry in client.organization.rate_limits.list(group_type="model_group"):
    for model in entry.models:
        group_of[model] = entry
```